An engineer at a travel startup runs an itinerary agent on Amazon Bedrock. He planned for it to draft schedules as files and also to pull opening hours from museum websites, and he needs to know which parts of that plan the built-in tools cover.

On Amazon Bedrock, the agent toolset of Claude Managed Agents (the built-in tools Claude uses on its own within a session) is available through the Managed Agents API in beta for all models, with one limit. The web fetch tool (`web_fetch`), which fetches content from a URL, and the web search tool (`web_search`) are not available there. Drafting schedule files falls to tools such as `read`, `write` and `edit`, which that limit does not cover. For web search, his agent can use AWS's Web Search Tool through Amazon Bedrock AgentCore Gateway.